`ttlMs`, the millisecond time-to-live on cacheable results in the Model Context Protocol (MCP) specification version 2026-07-28, is not a polling interval. Clients SHOULD NOT use it to trigger automatic background refetches. The intended pattern is on demand: the client checks freshness at the moment it needs the data and re-fetches only if the cached copy is stale. An implementation that chooses to poll anyway MUST apply jitter and backoff.